**Q: My manager says that the Claude Cookbook has a guide to finetuning whichever Claude model we like. Is that right?**

A: The guide is narrower than that. The tutorial is "Finetuning Claude 3 Haiku on Bedrock", written by David Hershey in August 2024 and listed in the Claude Cookbook's Fine-Tuning category. It is a step-by-step guide to finetuning one specific model, the older Claude 3 Haiku, on one specific platform, Amazon Bedrock. Finetuning means further training a model for your own purpose, and the guide's stated goal is custom tasks. Read it as instructions for Claude 3 Haiku on Amazon Bedrock as of August 2024, and not as a guide for other Claude models or platforms.